The effort parameter, Claude Platform's control for token spending, is a stable feature. These model IDs support it:

- Fable: `claude-fable-5-2`, `claude-fable-5-1`, `claude-fable-5`
- Mythos: `claude-mythos-5-2`, `claude-mythos-5-1`, `claude-mythos-5`, `claude-mythos-preview`
- Opus: `claude-opus-5-6`, `claude-opus-5-5`, `claude-opus-5`, `claude-opus-4-8`, `claude-opus-4-7`, `claude-opus-4-6`, `claude-opus-4-5-20251101`
- Sonnet: `claude-sonnet-5-6`, `claude-sonnet-5-5`, `claude-sonnet-5`, `claude-sonnet-4-6`
- Haiku: `claude-haiku-5-5`